Skills in the "Your organization" tab of Claude's Skills directory, on Team and Enterprise plans, can't be fully deleted from a user's list by that user. These are the skills available to the whole organization, whether provisioned by owners or published by colleagues. Only an organization owner can remove them from the directory.